NEXT-DIRECTIONS is where the launch-your-agent skill's primitive map places three Claude Managed Agents primitives. Webhooks go there for event-driven runs or unattended monitoring, with the founder's backend subscribing. Dreams go there when memory will grow messy. Self-hosted sandboxes go there for compliance or residency needs. The skill defines "deferred" by this placement: an item that ends up in the overview page's Next-directions column does not become an API call that day.